A hotel group's guest-messaging assistant runs on Claude, and the team wants another model to grade its replies. One engineer wants grades on every pull request. Another worries that a cheap grader will miss whether an apology strikes the right tone.

Three Claude models span the cost and quality range for this judging role:

- `claude-haiku-5-5` is cheap and fast enough to run on every pull request.
- `claude-sonnet-5-6` is the balanced middle.
- `claude-opus-5-6` is worth its cost when the quality criteria are nuanced enough that a weaker judge would miss the point.

The same choice applies to a pointwise judge, which scores one output against a rubric, and to a pairwise judge, which picks the better of two outputs. The team should decide deliberately instead of assuming a default, and should avoid picking the exact model that the assistant itself runs on.